A developer may want a record of the reasoning lost when a router sends a Claude Fable 5.2 conversation to another model. A colleague may want requests to continue temporarily, minus the affected thinking blocks, after a failed prefix check. The record appears in `input_transformations` as entries marked `reason: "model_binding_mismatch"`. The temporary behavior comes from `prefix_mismatch_behavior: "drop_block"`, which shouldn't become permanent. Both depend on a single beta header, `thinking-binding-controls-2026-08-01`.